**Where do I get report.md for the RAG lesson, and are the notebooks on Claude Academy too?**

report.md comes inside report.zip, found in the Downloads area at the end of the RAG (retrieval-augmented generation) implementation lesson of "Building with the Claude API". It's a fictional sample report, and it is the document the lesson searches. Unzip the archive and put report.md in the same folder as your code, which matches how the lesson's Python opens it:

```python
with open("./report.md", "r") as f:
    text = f.read()
```

The notebooks are a different matter: the course's notebooks aren't available on Claude Academy.